MCP, short for Model Context Protocol, is an open standard for plugging external systems into Claude as tools, meaning capabilities Claude can invoke. Such systems include GitHub, Jira, databases and internal APIs. If your team has MCP servers configured, Claude can query those systems and act on them directly. In Claude Code, the `/mcp` command manages MCP server connections and authentication.